**Which fields trigger `credential_host_not_allowed`**

`credential_host_not_allowed` can point to either of two fields in a Bundle credential request: `allowed_hosts` or `auth.token_endpoint`. The Claude Tag API, in beta for Claude Enterprise organizations only, returns it with status `400` when that field includes a host that no credential may reach. One of Anthropic's own hosts is an example. Drop the host to clear the error.